# Noise, reversion and stopping in eval hill-climbing

Eval hill-climbing, available through `/claude-api hillclimb`, improves a Claude-powered app by repeated rounds of change and measurement on a fixed eval. Cases are divided into a train split, whose failures are read to design changes, and a test split, which measures the outcome. Much of the discipline lies in deciding what a round has shown.

A round that loses ground even on the train split is undone before the next one starts, so that later changes are never piled onto a regression. The mixed case, where train drops and test rises, is read as noise when there are few reps, or repeated runs. Such a change survives only if a second run reproduces the pattern. When rounds tie, the later one is preferred.

Uncertainty about a variant can be reduced without starting a round. Additional reps are appended to the variant's `results.jsonl`, with matching additions to the baseline's file for fairness, and the report is rebuilt. It recalculates from every row present, which narrows the interval within the existing directory.

The end of the loop is also a matter of judgment. A plateau on the original goal need not finish the work, since the loop can be pointed at whichever untried guardrail metric or performance field has the most headroom, provided the gains already made do not regress. The user is asked first, because the goal was theirs. The budget guides the decision and is not a hard wall: if it is running low while the score still rises or an obvious idea remains, an extension is offered. The loop stops when no metric has obvious room left, or it reports the best variant so far and asks.